# Claude Desktop Managed Settings: Minimum Versions and What Each Key Does

Several managed settings for Claude Desktop depend on a software version. An administrator can compare a fleet against this table before deploying.

| Key | Minimum version |
| - | - |
| `disableDesktopLocalSessions` | Claude Desktop v1.37937.0 |
| `disableSshSavedPasswords` | Claude Desktop v1.49585.0 |
| `allowMobileSimulatorToolsOutsideSandbox` | Claude Desktop v5.1231.0 |
| `disableRemotePreviewScripts` | v5.1231.0 (Browser pane), v7.37095.0 (file pane) |
| `desktopMcpServersListScope` | Claude Desktop v6.28899.2 |
| `managedMcpServers` via gateway | Claude Code v2.1.232 on the gateway server |

The first four keys take the JSON boolean `true`.

`disableDesktopLocalSessions` removes on-device Code sessions and spares cloud sessions and SSH sessions to other hosts. `disableSshSavedPasswords` ends both the offer to remember SSH passwords and the use of saved ones, without deleting any. Both come from managed settings alone, and with server-managed settings both are set on the computer as well.

`allowMobileSimulatorToolsOutsideSandbox` preserves Claude's iOS Simulator tools where managed settings require the sandbox, and it belongs wherever that requirement is set.

`disableRemotePreviewScripts` silences scripts in HTML files opened in SSH and WSL sessions while external browsing continues. The string `"true"` is ignored, and the key isn't read from the remote machine or WSL distribution.

`desktopMcpServersListScope` picks where the managed `allowedMcpServers` and `deniedMcpServers` lists apply to MCP servers that users add to the app.

`managedMcpServers` distributes MCP servers to all users of Claude Desktop on 3P, by device management policy or a Claude apps gateway policy's `desktop` block. Entries carry an `"http"`, `"sse"` or `"stdio"` transport, connection details and an optional `toolPolicy` map limiting the server's tools. These fields differ from those of Claude Code's same-named setting.